A design agency asks its Go developer for a "do whatever comes up" helper for staff. Since the tasks are unknown, he is tempted to give it internet access just in case.

For Claude Managed Agents (beta), the rule points the other way. The agent toolset's web tools, `web_fetch` and `web_search`, should have `enabled` set to true only when the job, as it was described, needs the web. A general-purpose or open-ended job like this one keeps them off, and the developer tells the agency how to switch them on.

In the Go SDK, the switches sit in the toolset's `Configs`:

```go
Configs: []anthropic.BetaManagedAgentsAgentToolConfigParamsUnion{
    {OfWebFetch: &anthropic.BetaManagedAgentsWebFetchToolConfigParams{Enabled: anthropic.Bool(false)}},
    {OfWebSearch: &anthropic.BetaManagedAgentsWebSearchToolConfigParams{Enabled: anthropic.Bool(false)}},
},
```

Had the agency asked for an agent that researches competitors' websites, the described job would need the web, and `anthropic.Bool(true)` would be appropriate.